A newsroom's platform engineer is about to connect an S3 bucket for a headline-drafting tool and needs to know what access his AWS sign-in requires. His team writes some IAM policies by hand.

Setting up storage for Enterprise Frontier Safeguards (EFS), a beta feature on Claude Platform on AWS, needs permission on the IAM principal that you sign in with. There are two ways to get it. The `AnthropicFullAccess` policy already includes the permission.

A policy of your own must allow the required `aws-external-anthropic` actions on `Resource: "*"`. Among them are `RegisterAccountExternalStorage`, which connects a storage destination, and `ActivateAccountExternalStorage`, which runs **Test setup**. Workspaces can use the bucket once **Test setup** passes. If the engineer goes the custom route, he scopes these actions to `"*"`.